# Decision guide: changing or removing Datadog resources

The write method in Datadog's REST API depends on the resource. This guide follows the endpoint reference in the datadog-api skill of Anthropic's claude-tag-plugins repository.

**If you are editing a dashboard or a notebook,** send the entire document. `PUT /api/v1/dashboard/{id}` is a full replace, and `PUT /api/v1/notebooks/{id}` carries the same caveat. Fetch the current version with GET, change it, then PUT all of it back.

**If you want to silence monitor notifications,** schedule a downtime, which suppresses them. Choose `/api/v2/downtime`, because the v1 `/api/v1/downtime` endpoints are deprecated. When only one monitor should be muted, the documented approach is a v2 downtime whose `monitor_identifier` is `{"monitor_id": <id>}`.

**If a downtime needs adjusting or ending,** find it first. `GET /api/v2/downtime` lists downtimes (params `current_only` and `include=created_by,monitor`), and `GET /api/v2/monitor/{monitor_id}/downtime_matches` shows the active ones affecting a given monitor. PATCH on `/api/v2/downtime/{id}` updates it and DELETE cancels it. Since the cancel call answers `204 No Content`, add `-w '\n%{http_code}\n'` to the curl command to see success.

**If the resource is a service level objective (SLO),** use `POST /api/v1/slo` to create it and `PUT/DELETE /api/v1/slo/{id}` to update or delete it. The `type` must be `metric`, `monitor` or `time_slice`, and thresholds are written as `[{"timeframe":"30d","target":99.9,"warning":99.95}]`.

**If you are recording who owns a service,** use the Service Catalog. Its definitions hold owner, team, links and contacts, and `/api/v2/services/definitions` accepts GET to read them and POST to write them, with a `schema_version` parameter.